Every call writes to the cache and none reads from it: this pattern can appear when a Claude API prompt marks its changing tail for caching. Picture a product manual followed by today's timestamp and the customer's question. Cache writes happen only at the marked block, so marking the question stores a prefix hash that no later request reproduces. The manual is the last block identical across requests, which makes it the right place for the `cache_control` breakpoint.